The orchestrator pattern in Managed Agents keeps the frontier model away from raw material: cheap workers read it and report back distilled findings. That makes the pattern a poor fit when a task needs frontier judgment on the raw material itself, as in subtle document analysis rather than fact-finding. A cheap reader model may summarize away exactly what mattered before the orchestrator ever sees it.